The Notion plugin, available from Anthropic's plugin marketplace, is the companion to the Notion connector in Claude Tag. The connector supplies the connection to Notion's HTTP API with Claude's own credential, and the plugin is what lets Claude know how to call that API. An admin setting up Notion for Claude Tag should pair the two.